**Q: Some of our Claude plugin marketplaces come back with `sync_status: null`. Does that mean sync is broken?**

Null isn't a failure. In the Plugins API, `sync_status` reports the outcome of a marketplace's most recent synchronization, and it stays null until a synchronization has been attempted for the first time. A `manual` marketplace, whose Plugins are uploaded, therefore always shows null. A repository marketplace shows null only before its first attempt.

After that, `GET /v1/organizations/plugin_marketplaces` returns one of these named values:

- `success`
- `in_progress`
- `failed_content`
- `failed_transient`
- `failed_auth`
- `failed_limits`

For monitoring, watch the four `failed_` values. The API may also return a status it doesn't yet name, passed through as stored, so give your code a default case.